To save effort, an engineer at a media conglomerate reuses the single top-level credential for everything. It sits at the parent organization, above separate child organizations for radio, television and podcasts. When he asks for Claude spend broken out by the campaign label on each project, the response is a `400`.

Those labels are project tags, and reporting by them is a beta feature of the Usage and Cost Analytics API (beta header `analytics-usage-cost-2026-08-24`). A parent organization's key cannot group or filter a report by project tag; either kind of request returns `400`.

He needs each child organization's own Analytics API key. His job should make one request with the radio organization's key, another with television's, and a third with the podcast unit's, then combine the results in his own code.